**Matching impact stories and return on investment to their audience**

Some readers of a nonprofit's program data want a narrative of impact together with the return on investment. Those readers are major donors. When an organization asks Claude to turn a spreadsheet of program statistics into visuals for them, these two kinds of content deserve the most weight. A prompt might say, "Our audience is major donors, so tell the impact story and show return on investment," which separates the result from a version built for the board or for staff.